**Quick collision question: if an extra request key has the same name as a typed struct field in the Anthropic Go SDK, which value is sent?**

The extra field is sent. Request structs have a `.SetExtraFields(map[string]any)` method that puts non-conforming fields into the request body, and any extra field overwrites a struct field whose key matches. That overwrite is how you send a different type from the one the API specifies. Given a request struct `p` whose `x` is an int:

```go
p.SetExtraFields(map[string]any{
	"x": 0.01, // send "x" as a float instead of int
})
```

The body now carries `x` as the float `0.01`. For security reasons, use `SetExtraFields` only with trusted data.